**Using a connected authorization server in more Claude Tag channels**

To let Claude reach an OAuth 2.0 authorization server from an additional Slack channel, an admin applies the server's existing access bundle there. In Claude Tag, the bundle decides where a connection is available, and each authorization server has a single connection. An attempt to enter the same token endpoint again on the **Federated agent access** page ends with the error "This token endpoint is already connected in the bundle", which signals that the one connection exists already.